The lua-lsp plugin for Claude Code, from Anthropic's anthropics/claude-plugins-official repository, lists three Linux package manager commands in its README for installing the Lua language server. Ubuntu and Debian use snap with the `--classic` flag, Arch Linux uses `pacman`, and Fedora uses `dnf`. Each command runs with `sudo`.

```bash
# Ubuntu/Debian (via snap)
sudo snap install lua-language-server --classic

# Arch Linux
sudo pacman -S lua-language-server

# Fedora
sudo dnf install lua-language-server
```